**My manager asks why we'd bother with compaction when our Claude model's context window is big enough for our longest sessions. What do I tell her?**

Tell her that fitting is only one of two benefits. Compaction does extend the effective context length for conversations approaching the window limit. It also keeps the active context small, and that matters separately: Claude's response quality degrades as a conversation grows. Replacing older content with a concise summary reduces what the model works from on each turn.

On the Messages API, the automatic form is threshold compaction, a beta feature enabled with the `compact_20260112` edit and the `compact-2026-01-12` header. It triggers at 150,000 input tokens by default, and you can set the trigger as low as 50,000 tokens.